An unknown query parameter, a malformed pagination cursor and an oversized transcript page all produce HTTP 400 with type `invalid_request_error` in the Claude Compliance API, so status and type cannot tell them apart. Searching the message for "too large to read" is fragile, since the wording might change. The oversized-page case has its own marker: check whether `error.details.error_code` equals `transcript_page_read_limit_exceeded`.